Real operational savings in customer support come from resolution rates of 80-90%, according to Dimitri Masin. A resolution rate measures queries handled from start to finish with no human stepping in, which differs from a simple automation percentage. Anthropic's case study reports that this measure is the priority at Masin's company, Gradient Labs, whose platform for financial institutions runs mostly on Claude.